**Which settings should I deliberately break to verify a Keycloak realm that accepts grants from self-hosted Claude Managed Agents, and where do the results show up?**

There are four changes to try, each followed by a tool call from a test agent:

1. Remove one role from the test agent's user, once for each role, and call a tool that needs it.
2. Change the MCP server's URL in every scope's mapper.
3. Change the **Custom audience mapping** value on the deployment's client.
4. Replace the claim name in the `jwt-claim-enforcer` executor with one that grants lack.

Read each result in the session's deployment log. The first two must log `did not accept`, the third an `answer` of `invalid_grant`, and the fourth an `answer` of `invalid_request`. Undo each change after its call.